**Q: I read `artifact_motion_record_enabled` in the Claude Compliance API as a screen-recording switch only. Is there more to it?**

Yes, it covers camera and microphone as well. The update records that the organization changed the setting that lets members record their screen, camera and microphone and add the recording to a Motion piece.

The object, named `ArtifactMotionRecordEnabled` in the schema, is an entry in the `updates` array of a `ClaudeOrganizationSettingsUpdated` activity from `GET /v1/compliance/activities`. It carries an optional `previous_value` for the setting before the change and an optional `current_value` for the setting after it, each a boolean or null.

```json
{
  "type": "artifact_motion_record_enabled",
  "previous_value": false,
  "current_value": true
}
```